# Prompt Review: A Debugging Request for Claude on Amazon Bedrock

**What was submitted.** The draft prompt asks Claude to debug a Python function with the help of library documentation. The function and the documentation excerpt are pasted one after the other with nothing between them.

**Comment 1: separate the two kinds of content.** Both pieces contain code, so it is unclear which lines are the buggy program and which are reference material. Wrap each in its own XML tags, which are paired opening and closing markers:

```
<my_code>
from datavortex import Pipeline, DataSource

def process_data(input_file, output_file):
    pipeline = Pipeline()
    source = DataSource.from_csv(input_file)
</my_code>

<docs>
# Creating a data source from data vortex
csv_source = DataSource.from_csv("data.csv")
</docs>
```

In this version Claude can easily tell the code that needs fixing, inside `<my_code>`, from the material that should guide the fix, inside `<docs>`.

**Comment 2: the names are yours to choose.** The author asked whether `my_code` is a valid tag. It is. Tag names in a prompt for Claude don't have to conform to an official XML specification, so a custom name that describes the content is fine.

**Comment 3: prefer the more specific name.** An earlier revision proposed `data` as the tag for one of these blocks. That name is permitted, but specific names generally work better than generic ones. The names `my_code` and `docs` each say what the block holds, and `data` doesn't.

**Comment 4: expectations for other prompts.** The author offered to tag every prompt in the project. This one mixes two distinct types of content, so it is a good candidate. Simple prompts might not improve dramatically from the same treatment.